A studio building a multiplayer card game has an argument going. Tomás wants the automated security review to stop more pull requests, and Wen complains that it already stops too many.

In the Claude Security GitHub action, the `fail_on` input sets which findings fail the job, and if the job is a required check, those findings block the merge. The default, `high`, fails on any CRITICAL or HIGH finding.

Tomás's choice is `fail_on: medium`, which adds MEDIUM findings. It catches more flaws and blocks more merges. Wen's choice is `fail_on: confident-high`, which fails only on CRITICAL or HIGH findings of high confidence. It blocks fewer merges, but it passes a real CRITICAL or HIGH finding of medium or low confidence.

```yaml
          fail_on: medium
```

Either way, AI agents set each finding's severity and confidence, and both can change between runs.